When a user asks Claude to answer a Gleap ticket, reply or respond to one, or write a customer response, the request calls for a draft based on help center content and on that customer's history. In the Gleap plugin on the Claude marketplace, the skill intended for these requests is named `draft-support-reply`. What it produces is a draft, and sending waits for the user's approval.